A root-schema reference, written `"$ref": "#"`, isn't rejected by the Claude API when it appears outside `$defs` and `definitions`. Acceptance doesn't mean support: Claude structured outputs, for JSON outputs and strict tools alike, don't support recursive schemas. When the result is a tree, request a flat array and have each item name its parent. Some rules and limits are different on Claude 5.5 and earlier models.